To save a step, a garden-design service prepares each landscaper's Claude approval link at signup, stores it, and puts it in the next morning's welcome email. Landscapers who click it see an error page and are never sent back to the service.

The stored link is the problem. In Claude Platform OAuth linked billing (beta), the pushed authorization request returns a `request_uri` with two limits: it expires 10 minutes after you create it, and it works once. With an expired or already used value, the approval page displays an error and doesn't send the browser back to your app, so your redirect URI receives no callback at all.

The email should point to a page in the service, and the service should create a new pushed authorization request when the landscaper is ready to approve. A second attempt needs its own new request too.